**MCP icons and resource exhaustion**

Icons exposed through the `icons` property of the Model Context Protocol (MCP) can be used in resource exhaustion attacks. Revision 2026-07-28 of the specification requires consumers to be resilient against oversized images, large dimensions and excessive frames, such as those in GIFs. Consumers MAY set limits for image size and content size.